Changing how health data is visualized, while leaving the existing data pipeline without an overhaul, was the idea behind a 2025 pilot that included Burkina Faso among its locations. Frontline health staff and measurement specialists were the people given the tool, and Anthropic backed the Burkina Faso pilot with an in-kind license. The organization running it was the International Rescue Committee, and the product deployed was Claude Enterprise.